**Why the history can end on tool results**

The developer of a dairy farm's feed-planning assistant assumes that a reply from Claude always sits after each batch of tool results. Occasionally it doesn't, and the code that adds the ration-optimizer's final output misplaces it.

In an async tool loop on the Claude Messages API, where slow calls run in the background, results can be left with no response after them in two ways:

* Claude's response was empty. It is left out of `messages`, and the loop continues.
* The loop stopped before storing a response, after an error or a response that stopped early (for example on `max_tokens`). The running calls are then ended.

Anthropic's Python example skips empty responses with one condition:

```python
def add_response(content: list[ContentBlock]) -> None:
    if content:
        messages.append({"role": "assistant", "content": content})
        last_results.clear()
```

`last_results` tracks the latest results. In both cases, further results go into the existing `user` message.